Improving an existing draft's argument, structure, clarity, tone and precision carries the risk of altering what it says. The Content Writer Skills - Automations.app plugin in the Claude marketplace includes a skill described as making these revisions with no silent changes to factual meaning, author intent or approved legal wording. This Agent Skill is named content-editorial-revision.